Picking a default model, settling model access and deciding on data retention are among the org-level choices that a Claude Enterprise admin faces during setup. Anthropic groups these decisions, together with the settings most important for solid governance, under the topic of choosing org defaults. Admins can see that topic covered by Anthropic's Customer Success team in the webinar titled "Configuring Claude: Guidance for Enterprise Admins".